**Q: Is there some upload method under `sessions` for getting a data file to Claude Managed Agents? PHP, and fairly new to this SDK.**

The upload happens on `$client->files`. The session that later mounts the file is created separately on `$client->beta->sessions`. Open the file, wrap the handle with `FileParam::fromResource()`, and state its content type:

```php
use Anthropic\Core\FileParam;

$file = $client->files->upload(
    file: FileParam::fromResource(fopen('data.csv', 'r'), contentType: 'text/csv'),
);
echo "File ID: {$file->id}\n";
```

The returned `$file->id` is the file ID. Keep it, because that value is what you pass as `fileID` when mounting the file through the `resources` argument of `$client->beta->sessions->create()`. Note the import: `FileParam` sits in the `Anthropic\Core` namespace.